A completion badge and a final assessment quiz sit at the end of one Claude Academy course that checks understanding along the way with module quizzes. Counting the final assessment, learners meet eight quizzes, each labelled with its place in the series (for example, "Quiz 6 of 8"). That course, available at academy.claude.com, is "Claude with Amazon Bedrock".